The MCP Server Evaluation Guide in Anthropic's mcp-builder skill (anthropics/skills repository) rules out evaluation questions that can be solved with a straightforward keyword search. Authors are told not to include specific keywords from the target content and to use synonyms, related concepts or paraphrases instead. A question should require multiple searches, analysis of multiple related items and extraction of context, and only then the derivation of the answer.